A managed settings file, together with the organization's secrets tooling, is how admins distribute an LLM gateway's base URL and a credential to developers who use Claude Code. This is the third step of a gateway rollout, after deploying the gateway and issuing developer credentials. If the organization has no settings distribution in place, developers set the variables themselves. Afterward, each developer checks for the configuration in Claude Code so that distribution problems surface early.